A failure taxonomy is the part of a `/claude-api hillclimb` report that breaks down why a Claude-powered app scored zero on eval cases. It is included when the zeros have mixed causes. The taxonomy counts refusals, harness or serving errors (the harness being the code that runs the eval), and timeouts, and sets them against genuine capability misses. One overall failure rate would hide that breakdown.